**Anthropic TypeScript SDK 1.11.0 and 1.12.0**

Claude Code managed settings became part of the Admin API in version 1.11.0 of the Anthropic TypeScript SDK, released on 2026-11-19. That version also attached the `sandbox_egress_restricted` error to the Admin API's plugin methods. One day later, on 2026-11-20, version 1.12.0 added a single feature, the `image_dimensions_too_large` error code.